The good-standing rule reaches beyond the Opus family. It lets the Claude API discard a thinking block (Claude's earlier reasoning, sent back by your code) when another account produced it and that account is no longer in good standing, without failing the request. In addition to Claude Opus 5.6, 5.5, and 5, it applies to requests to Claude Fable and Claude Mythos models, Claude Sonnet 5.6, Claude Sonnet 5.5, and Claude Haiku 5.5.